An agency builds a Ruby app that drafts newsletters for its clients. The developer is handed an API key that is not limited to a single workspace, and she looks for a way to say which workspace her Claude API requests belong to.

For such a key, naming the workspace is required. In the Anthropic Ruby SDK, a key that isn't scoped to one workspace must pass `workspace_id:` on each `create` call, with an ID of the form `wrkspc_...`:

```ruby
message = client.messages.create(
  model: :"claude-opus-5-6",
  max_tokens: 16000,
  workspace_id: "wrkspc_...",
  messages: [{ role: "user", content: "Draft a spring newsletter intro." }]
)
```

She replaces the placeholder with her real workspace ID. Since the requirement applies per call, she goes through the app and adds the argument to every `create` it makes.